**`request_counts` on a listed Message Batch**

`request_counts` is an object on each batch in the example response of the Claude API's List Message Batches endpoint, `GET /v1/messages/batches`. It gives the number of requests in five states: `processing`, `succeeded`, `errored`, `canceled` and `expired`. In the example batch, 100 requests are processing, 50 succeeded, 30 errored, 10 were canceled and 10 expired:

```json
"request_counts": {
  "canceled": 10,
  "errored": 30,
  "expired": 10,
  "processing": 100,
  "succeeded": 50
}
```